An agency ships the same parking-fee adder to three clients, whose sites run on Java, PHP and Ruby. Copying the function body from one codebase to the next breaks on the line that reads Claude's arguments.

Each SDK's tool runner (beta), the helper that executes tools when Claude calls them, hands over the arguments in its own shape. Java supplies an instance of the tool's input class, so values are typed fields. PHP passes an associative array. Ruby provides an object with an accessor per field.

```java
input -> BetaToolResultBlockParam.Content.ofString(
    String.valueOf(input.a + input.b))
```

```php
run: fn (array $input): string => (string) ($input['a'] + $input['b']),
```

```ruby
def call(input)
  (input.a + input.b).to_s
end
```

Dot access such as `input.a` is therefore right for Java and Ruby, while PHP needs the bracket form `$input['a']`.